**Q: In which cases do Claude Sonnet 5.6's thinking blocks just get thrown away?**

The API drops them in two situations.

The first is a change of model. Reasoning from Claude Sonnet 5.6 carries over only to Claude Opus 5.6. If a conversation moves to any other model, the API drops those thinking blocks because the target can't read them.

The second is a change of account. A Claude Sonnet 5.6 thinking block works only in the account that produced it or in a linked account. Send the conversation through any other account and the blocks are dropped there too.

If you save conversations and resume them later, record which account each one came from, and replay it through that original account.